A parcel-tracking agent on the Claude API reasons, calls a carrier lookup tool and then continues. Wanting that reasoning cached, the developer tries to mark it directly as the place where caching should end.

A thinking block can't carry `cache_control`, the field that marks a cache breakpoint. The block is cached as part of the content that precedes a later breakpoint, so the marker belongs on something after it, such as the tool result:

```text
User:      Where is my parcel?
Assistant: [thinking] [tool_use]
User:      [tool_result, cache breakpoint]
```

Timing matters too. In a tool loop, the history is cached when the request containing the tool results is sent, and the cached history includes its thinking blocks.